**When a hill-climbing round needs a human to look at the diff**

Certain edits in eval hill-climbing for a Claude-powered app cannot go through without a person. After a patch modifies one of a designated set of paths, the following run halts, and the round proceeds only once the user has seen the diff and agreed to it. In the `/claude-api hillclimb` loop, the designated paths are those listed in `_state.json.harness_paths`, and the halted run is waiting for `--approve-harness`.